**Our network is flaky and long Claude jobs keep dying midway. Is there an option that doesn't depend on the connection staying up?**

Look at the Message Batches API. An ordinary long request to the Claude API needs one unbroken connection until the response arrives. With Message Batches, you poll for results instead, which means checking back to see whether they are available, so an uninterrupted connection isn't required.

Reliability differs from one network to the next, and polling helps you manage that risk. Message Batches is one of the two options to consider for long-running requests, especially those over 10 minutes. The other is the streaming Messages API. When the worry is specifically an unreliable network, polling is what makes batches a good fit.